**Where do custom UI components go in the claude-agent-sdk-demos email agent? I want to add my own chart and can't tell which folder it belongs in.**

The UI State and Components Specification for the email agent in `anthropics/claude-agent-sdk-demos` puts the files you author in `agent/custom_scripts/components/`. Each one is a `.tsx` file, since a component is a React view written in TypeScript that renders persistent UI state in the chat. The layout's examples are `spending-chart.tsx`, `package-timeline.tsx` and `task-kanban.tsx`, and your chart would sit next to them under its own name.

A second folder, `client/components/custom/`, is designated for dynamically loaded components.

```
agent/custom_scripts/
└── components/
    ├── spending-chart.tsx
    ├── package-timeline.tsx
    ├── task-kanban.tsx
    └── [custom-component].tsx

client/components/custom/
└── (dynamically loaded components)
```